**Q: A sub-agent in Clinical Trial Forecast can use any tool it happens to have, right?**

No. The Clinical Trial Forecast skill in Anthropic's anthropics/life-sciences repository quotes the permitted outside tools in each sub-agent's brief under the words "Data access the person allowed". These can be a registry or literature connector belonging to the person's organization, or the task's web search and web fetch. They apply only where the person said that their organization permits them for this work. The skill's instruction is to use exactly those tools and no other, even if the sub-agent has more tools available.